**Q: I want to automate onboarding and offboarding for our Claude Enterprise org through the Admin API. Which permissions does the key need for invites and removals?**

Admin API user management has two member scopes for an Enterprise Admin API key. Changes need `write:members`, which lets the key create and withdraw invites, remove members and change their roles. It also allows signing members out everywhere, a capability that is in beta.

The read side is `read:members`. With it, the key can list and look up both members and invites, and read roles along with their permissions. `write:members` doesn't cover the read endpoints, so a script that looks a person up before removing them should hold both scopes.